**Quick check before I link HubSpot tickets: ticket → contact is 16 and contact → ticket is 15?**

Both are correct. Those are HubSpot's built-in association type IDs as listed in the HubSpot plugin's API reference in anthropics/claude-tag-plugins, and like all such IDs they are directional. The other ticket pairs follow the same pattern. Ticket → company is 339, or 26 for the primary type, while company → ticket is 340, or 25 for the primary type. Ticket → deal is 28, and deal → ticket is 27.

If you have any doubt, confirm the IDs live from the v4 labels endpoint, since a stale or misremembered ID silently links the wrong records:

```
GET /crm/v4/associations/{from}/{to}/labels
```